**Shipping a new version of an organization's Plugin**

Members of an organization are served a new version of an organization-owned Plugin once its files are uploaded through the Claude API, unless the served version has been pinned. A pinned Plugin, one whose served version was set with Update Plugin, stores the upload and keeps serving what it served before. The upload is a POST to the Plugin's `versions` path, an operation named Create Plugin Version:

```
POST /v1/organizations/plugins/{plugin_id}/versions
```